**Q: My understanding is that the TRES Finance swap repricing skill changes the received side of a swap and leaves the side we gave up alone. Is that right?**

Yes. The tres-asc845-swap-reprice-skill, part of the TRES Finance plugin for Claude Code, reprices inflow legs to match outflow legs. It implements equal-value exchange under ASC 845 (Nonmonetary Transactions). The skill's reasoning is that, in a simultaneous swap, the fair value of the asset surrendered (the outflow) is the best evidence of the fair value of the asset received (the inflow). The outflow value therefore serves as the reference, and the inflow values are adjusted until they equal it, which brings the clearing account to zero.